**How do I opt in to a beta with `AnthropicBedrock` in Python?**

*I know my way around the Anthropic Python SDK. On Amazon Bedrock's `bedrock-runtime` endpoint, do I have to build the request body myself to send a beta?*

There's no need. Call `client.beta.messages.create` on your `AnthropicBedrock` client, list the beta name in `betas`, and include the parameter that the beta defines. The SDK calls Bedrock's InvokeModel API, which reads betas from the body's `anthropic_beta` array, and the SDK puts your `betas` value in the body for you.

```python
from anthropic import AnthropicBedrock

client = AnthropicBedrock(aws_region="us-west-2")

response = client.beta.messages.create(
    model="global.anthropic.claude-opus-4-6-v1",
    max_tokens=16000,
    betas=["compact-2026-09-04"],
    messages=[{"role": "user", "content": "Name the main entities for a recipe app."}],
    compaction={"type": "summarize"},
)
```

For another beta, swap both the name and the `compaction` parameter. Install with `pip install -U "anthropic[bedrock]<2"`, since models numbered 4.6 or lower don't support the latest SDK's default API version on Bedrock.